# Lab notes: bringing up and later upgrading a GKE install

These notes follow a new install of the latest release of self-hosted Claude Managed Agents on Google Kubernetes Engine (GKE).

**Cluster version.** The Agent Sandbox add-on, GKE's form of the sandbox controller, has a floor of 1.35.2-gke.1269000. Moving to 1.36.3-gke.1767000 or later first is preferred. Below that version the install runs on the add-on's `v1alpha1` API, where an automatic GKE upgrade can break the sandboxes.

**Add-on.**

```bash
gcloud beta container clusters update <cluster> --enable-agent-sandbox
```

A cluster that already had the add-on enabled needs a check for a required migration, even with zero sandboxes.

**If the cluster could not be upgraded.** Hold automatic upgrades, install, and migrate the sandboxes before the hold expires. Release 0.16.0 follows a different rule: remain on GKE 1.35 and hold automatic upgrades, since GKE offers no way back to an earlier minor version.

**Helm.** On 1.36.3-gke.1767000 or later, use a version outside 4.0.0 through 4.1.0. Those versions install the sandbox chart, and the trouble appears afterward, when the chart can refuse `helm upgrade`.

**Before a later upgrade in `closed` or `gateway` egress mode.** Sandboxes run startup checks and will not start if a supposedly blocked address answers. List the pods, choose a running one in which no session has run a command, and probe every address and port for the mode, such as Google Cloud's DNS:

```bash
kubectl -n cma get pods -l anthropic.com/role=sandbox -o wide
kubectl -n cma exec <pod-name> -c worker -- nc -z -w 3 169.254.169.254 53 && echo reachable
```

Seeing `reachable` predicts a failed check, while a blocked address yields only an exit code. Errors about the pod or `nc` itself show that the probe never ran.